In the enterprise-search plugin (GitHub repository anthropics/knowledge-work-plugins), the `search-strategy` skill names two cases where Claude should not ask the user for clarification. One is a query that is already clear enough to produce useful results. The other is a query with only minor ambiguity, which Claude can resolve by returning results from multiple interpretations. In both cases the search goes ahead without a clarifying question.